**Cobrowse SDK API: base URL? And where's the original spec?**

The base URL is `https://api.zoom.us/v2`. That value comes from the Zoom Cobrowse SDK API reference (`cobrowse-sdk-api.md`), a file in the partner-built Zoom plugin in Anthropic's knowledge-work-plugins repository. For the original specification, the same reference names an OpenAPI JSON file as its canonical source:

```
https://developers.zoom.us/api-hub/cobrowse-sdk/methods/endpoints.json
```

The two hosts play different roles. The address on `developers.zoom.us` holds the machine-readable description of the endpoints, while `api.zoom.us/v2` is the base for the endpoint paths themselves, such as `/cobrowsesdk/live_sessions`. For authentication details, the reference points to a separate file, `authentication.md`.